**Federated agent access page in Claude Tag**

Federated agent access is the Claude Tag admin page for managing federated connections: gateways, AWS roles, Google Cloud identities, and authorization servers. It appears under **Claude Tag** in the admin settings sidebar. Only an organization Owner, or an admin with full Claude Tag management permission, can change these connections. Channel managers can't connect a gateway, cloud role, or authorization server, and neither can admins whose Claude Tag permission covers specific channels only. Those accounts get the message "This needs full Claude Tag management permission. Ask an organization owner."